A game studio is moving its character dialogue server to asyncio and swapping the `Anthropic` client for `AsyncAnthropic`. The server has a plain `def` function that logs every Claude request, and the developer plans to hand it to the new client unchanged.

That function is middleware, code that the Anthropic Python SDK runs before sending a request and after receiving the response. `AsyncAnthropic` accepts only async middleware, so the function needs three edits:

- Declare it with `async def`.
- Forward the request with `await call_next(request)`.
- Use the `AsyncCallNext` and `AsyncAPIResponse` types in place of `CallNext` and `APIResponse`.

With type hints omitted, the converted function reads:

```python
async def logging_middleware(request, call_next):
    print(f"-> {request.method} {request.url}")
    response = await call_next(request)
    print(f"<- {response.status_code}")
    return response
```

Code above the awaited call runs on the way out, and code below it runs on the way back.